`APIConnectionError` is the exception that the Anthropic Python SDK raises when it can't reach the API. Timeouts have their own subclass of it, `APITimeoutError`, raised when a request times out. For more detail on the failure, read `__cause__`, which holds the underlying exception.

```python
import anthropic

client = anthropic.Anthropic()
try:
    client.messages.create(
        max_tokens=1024,
        messages=[{"role": "user", "content": "Hello, Claude"}],
        model="claude-opus-5-6",
    )
except anthropic.APIConnectionError as e:
    print(e.__cause__)
```